Create Workspace Member in the Claude API responds to a successful request with HTTP status 200 and a JSON `WorkspaceMember` object. For a request that added a user with the role `workspace_admin`, the body looks like this:

```json
{
  "type": "workspace_member",
  "user_id": "user_01WxYzAbCdEfGhJkMnPqRsTu",
  "workspace_id": "wrkspc_01AbCdEfGhJkLmNpQrStUvWx",
  "workspace_role": "workspace_admin"
}
```

The body identifies the user, the Workspace and the role that the member holds.